A museum curator asks Claude which earlier conversation settled the wall text for a ceramics exhibit. Claude finds it and summarizes it, but she wants to reread the whole exchange, and she has been noting titles on paper to look sessions up afterward.

In Claude Desktop on third-party (3P), Claude can search the user's other chats and tasks on the device. In Claude Desktop 20.10192.0 or later, the user can also ask Claude for a link to a chat or task that the search found. The curator types a request such as "Give me a link to that conversation." When she clicks the link in Claude's reply, the chat or task opens in Claude Desktop, and she can read it in full.